Passing a malformed value as `session_id` when reading a cloud session's messages through the Claude Compliance API does not produce a not-found error. Error handling that watches only for 404 on `GET /v1/compliance/apps/sessions/remote/{session_id}/messages` would miss this failure, since the endpoint replies with 400 Bad Request. The trigger is a session ID that is not a well-formed `cse_` identifier, the ID form used for remote sessions.